# Anatomy of Anthropic's Marketing Plugin

Anthropic publishes a Marketing plugin in its GitHub repository anthropics/knowledge-work-plugins. In that repository, a plugin bundles the skills, connectors, slash commands and sub-agents for a specific job function. The Marketing plugin is primarily designed for Cowork, Anthropic's agentic desktop application, though it also works in Claude Code. Its scope takes in five areas of work: content creation, campaign planning, brand voice management, competitive analysis and performance reporting.

The plugin's README describes three kinds of components.

**Slash commands.** These are the instructions a user types, each beginning with a slash. The plugin provides seven: `/draft-content`, `/campaign-plan`, `/brand-review`, `/competitive-brief`, `/performance-report`, `/seo-audit` and `/email-sequence`.

**Skills.** Each skill covers the methods and materials of one marketing subject. There are five: `content-creation`, `campaign-planning`, `brand-voice`, `competitive-analysis` and `performance-analytics`. Their names track the plugin's five areas of work closely, and they are written without a leading slash.

**MCP servers.** These are the integrations with outside tools. The plugin works with ten of them: Slack, Canva, Figma, HubSpot, Amplitude, Notion, Ahrefs, Similarweb, Klaviyo and Supermetrics. A user who meets an unfamiliar placeholder, or who needs to check which tools are connected, should consult the plugin's CONNECTORS.md file.

The counts are therefore seven commands, five skills and ten MCP servers.